**Do old timers pile up while editing?**

Kwame is developing a clock pane as a Claude Code mod, a plugin whose code draws interface. He edits the module dozens of times an hour, and each edit reloads it. He suspects every reload leaves another repeating job running in the background, and he has started writing bookkeeping code to cancel the leftovers.

His timer looks like this:

```javascript
on('session.start', async ($, e, next) => {
  $.clock.every(1000, () => $.ui.invalidate('ui.render'))
  return next(e)
})
```

The bookkeeping isn't needed for reloads. A `$.clock.every` timer started in the `session.start` hook stops after the module reloads, and the fresh instance of the module starts a timer of its own. After each edit, Kwame's pane goes on redrawing once a second, driven by the new instance's timer in place of the old one.